**Is a harness allowed to write the `tool_use` block itself?**

*I always believed only Claude produces tool calls. I want a shared notes file loaded without asking Claude to fetch it.*

Your code can append the call. After the next user message, add an `assistant` message containing a `tool_use` block for a file-reading tool that is declared in `tools`. Directly after it, add a `user` message whose `tool_result` holds the file and has a `tool_use_id` matching the call's `id`.

Leave both messages in the history from then on. When the notes change, append a new pair with a new `id` and keep the earlier pair untouched. This keeps text that others can edit inside a `tool_result` block, out of places where Claude reads it as an instruction.